# Reading exercise: what does this Claude Code output tell you?

Each item describes output from Claude Code 2.1.359 (January 5, 2027). Decide what it means, then read the answer.

**Item 1.** A WebFetch call, made by Claude to retrieve a page, fails with an error about the domain safety check. A colleague concludes that the site rejected the request.

*Answer:* The conclusion is wrong. The release changed this error to say that Claude Code itself blocks the host and that the site was not contacted.

**Item 2.** The JSON output of a `claude -p` run has two sites under `permission_denials`.

*Answer:* As of 2.1.359, the field began to include each site that the sandbox blocked and nobody could be asked about. The two entries can be such blocks, and they don't show that a person turned the sites down.

**Item 3.** `/claude-api prompt-audit` flags a schema and a missing retry in code that calls Sonnet 5.6 (`claude-sonnet-5-6`).

*Answer:* These are the causes that the audit was improved to find. Schemas and missing retries can produce structured output problems on Opus 5.6 and Sonnet 5.6.

**Item 4.** `/claude-api hillclimb` reports a gain, attaches a warning, and proposes more test cases.

*Answer:* Both additions came with the release, for `hillclimb` and for `build-eval`. The warning is that the reported gain may run high. The proposal of more test cases appears when repeat runs won't help, so rerunning the same cases is the wrong response to it.